`data/` is the directory that the last step of a Docker Compose MCP tunnel teardown deletes. MCP tunnels on Claude Platform are in research preview. After `docker compose down` and archiving the tunnel in the Claude Console, the operator runs:

```bash
sudo rm -rf data
```

That command removes the private keys and certificates. It also removes the tunnel token for deployments set up through the programmatic flow, which store the token at `data/tunnel-token`. A deployment set up through the manual flow holds its token in the shell environment, outside this directory.